Someone tightened the limits on a startup's nightly code review, and the backend developer on duty now finds this in the log instead of a verdict:

```
REVIEW-RUN-INCOMPLETE stage=cold subtype=error_max_turns reason=max_turns
```

The Claude Cookbook's `scheduled_review.py`, which runs on the Claude Agent SDK for Python, prints `REVIEW-RUN-INCOMPLETE` and exits 1 when a run ends on a terminal error result. Most often a bound was exceeded, here the turn cap; `subtype` names what ended the run. A bounds failure keeps the session file, and the fix is a config change to the limits at the top of the script.

Two variants read differently. With `stage=usage` and exit code 2, the invocation itself is wrong, such as a missing repository argument, so the crontab entry needs fixing. After a session crash, the line can print `cost_usd=0.0000`, which means that the cost is unknown rather than zero.